Before launch, the developer of a bedtime-story app prepares an email to dispute a charge. Each story agent has a 50-cent limit, and one of them stopped at 53 cents.

The email can stay unsent, because the figure is expected behavior and not a billing error. Session budgets in Claude Managed Agents (beta, header `managed-agents-2026-04-01`) are enforced between model requests, never in the middle of one. Before each request the platform checks list cost, the session's running total at public list rates. The story agent's last request was admitted while that total was still under the cap, and it ran to completion, carrying the total across.

A paused session's `list_cost` thus reads at or a fraction past `max_list_cost`, such as `"53"` against `"50"`, both in cents. The app's accounting should accept that reading when `stop_reason` is `budget_reached`, treating the budget as a bound on new work.